Two separate questions come up when a Claude API application gets expensive: "Am I paying full price for the same context again and again?" and "How large is this request before I commit to it?" Each has its own answer in TypeScript. Resending identical context calls for prompt caching. Sizing a request ahead of time calls for token counting, done through `client.messages.countTokens`. Both cost optimization strategies are available in the `@anthropic-ai/sdk` package, installed with:

```bash
npm install @anthropic-ai/sdk
```